Support for `output-300k-2026-03-24`, the beta header that allows up to 300k output tokens on the Message Batches API, extends across three Claude model families. On the Opus side it covers Claude Opus 4.6, Opus 4.7, Opus 4.8, Opus 5 and Opus 5.5. Among Sonnet models it covers Claude Sonnet 4.6, Sonnet 5 and Sonnet 5.5. Claude Haiku 5.5 is the one Haiku model on the list.